**Mapping a search hit onto a Claude API block in Go**

A search hit destined for Claude comes with a location, a heading and a body of text, and the developer also decides on citation settings. The Anthropic Go SDK has a field for each piece. The location, for instance `"https://docs.example.com/auth"`, is a string in `Source`. The heading, for instance `"Authentication"`, is a string in `Title`. The body goes in `Content`, and the citation config goes in `Citations`. All four belong to `anthropic.SearchResultBlockParam`, which represents a `search_result` block:

```go
result := anthropic.SearchResultBlockParam{
    Source:    pageURL,
    Title:     pageTitle,
    Content:   []anthropic.TextBlockParam{{Text: pageBody}},
    Citations: anthropic.CitationsConfigParam{Enabled: anthropic.Bool(true)},
}
```